# Workflows and Agent Autonomy

AI agents make decisions autonomously, and a workflow is a way of giving that autonomy structure. Anthropic sets out this relationship in "Common workflow patterns for AI agents—and when to use them", a Claude Platform article published on March 5, 2026, which offers practical guidance on organizing agent tasks with three patterns and weighs the tradeoffs and benefits of each.

The article starts from a contrast. A fully autonomous agent decides everything for itself: which tools to use, what order to execute tasks in, and when to stop. A workflow fixes part of that picture in advance. It establishes the overall flow, defines checkpoints, and sets boundaries for how agents operate at each step, while dynamic behavior remains possible inside those boundaries. In Anthropic's words, "Workflows don't replace agent autonomy; they shape where and how agents apply it." An individual step can still draw on an agent's reasoning and tool use, even though the orchestration as a whole follows a defined path.

Anthropic illustrates the idea with a manufacturing assembly line. Every station has a skilled worker who makes decisions about that station's particular tasks, yet the overall flow was designed ahead of time. This holds even when a step involves a dynamic decision such as routing or a retry.

Three patterns are named:

1. **Sequential workflows** execute tasks in a fixed order.
2. **Parallel workflows** run independent tasks across agents simultaneously.
3. **Evaluator-optimizer workflows** handle outputs that need iterative refinement.

Anthropic presents these as building blocks, not rigid templates, and expects teams to combine or nest them often as requirements evolve.